A museum's visitor guide should stop offering its slow custom audio tour generator near closing time. The developer's first idea is to delete the generator from the tool list partway through the conversation.

In a Claude Messages API conversation that uses async tools, whose calls keep running and deliver results later, the way to stop Claude from calling a custom tool is different: keep its definition and withdraw the tool with a `tool_removal` block. A tour that was already being generated isn't stranded, because a call still accepts late results after its tool is withdrawn.

The `tool_removal` block is part of mid-conversation tool changes, which are in beta. On a model without them, answer any further call to the generator with a `failed` result that says the tool is no longer available.